Webinars at Viktor's training company run on Thursdays, and a sticky note reminds him to start the write-ups the next morning. He has already saved his process as a custom skill named `/repurpose-webinar`.

A scheduled task in Claude Cowork can run that skill automatically. Viktor creates one by opening Scheduled in the sidebar or by asking Claude:

```
Set up a scheduled task: run /repurpose-webinar every Friday at 9am against the newest transcript in the Webinars folder, and write the blog, thread, and social drafts to that webinar's folder.
```

One condition applies because `Webinars` is a folder on his computer. For Claude to access it during the scheduled task, the computer must be on and awake with the Claude desktop app open, so Viktor leaves his machine running on Friday mornings.